**`no matches for kind "SandboxTemplate"` in a `cma-sandboxes` upgrade on GKE**

`no matches for kind "SandboxTemplate"` is the error that stops `helm upgrade` of the `cma-sandboxes` Helm chart, which runs the self-hosted sandboxes of Claude Managed Agents on Kubernetes. It appears on GKE when the cluster has already removed the `v1alpha1` Agent Sandbox API and the Helm release was never moved to `v1beta1`. GKE 1.37.2-gke.1325000 is the version that removes `v1alpha1`. To confirm the cause, list the API versions the cluster serves. In this situation only `v1beta1` is printed:

```sh
kubectl api-versions | grep agents.x-k8s.io
```